On his MacBook, a DevOps engineer keeps seeing `ENOTEMPTY: directory not empty, rename` whenever he updates Claude Code through npm. npm can't move the old package directory aside, so he has to clear it by hand before reinstalling.

On macOS or Linux, two commands do it, using `npm root -g` to find the global package directory. The first removes the package and the second removes leftover temp directories:

```bash
rm -rf "$(npm root -g)/@anthropic-ai/claude-code"
rm -rf "$(npm root -g)/@anthropic-ai/.claude-code-"*
```

If Zsh answers the second with `no matches found`, there were no leftovers. He should first compare the `npm error path` line with what `npm root -g` prints. When the named directory isn't under it, for example after switching Node versions with nvm, he deletes the directories the error names instead.